**`describe-cluster` as step one of EKS federation**

`describe-cluster`, an `aws eks` subcommand, supplies the first value needed when configuring an EKS cluster for Claude API Workload Identity Federation with projected tokens: the cluster's OIDC issuer.

```bash
aws eks describe-cluster \
  --name <cluster-name> \
  --query "cluster.identity.oidc.issuer" \
  --output text
```

Its output resembles `https://oidc.eks.us-west-2.amazonaws.com/id/6FA42E7BFDE8549CB...`. Every cluster has a unique issuer, and this URL is the one registered with Anthropic as a federation issuer.